A data engineer's nightly jobs sign in to Anthropic with tokens from the company's identity provider. His team has decided that no such token should be accepted if it was issued to last longer than an hour.

The `max_jwt_lifetime_seconds` setting on a federation issuer, the Claude API's record of a trusted external OIDC provider, enforces that limit. It is the maximum allowed spread between an assertion's `iat` (issued at) and `exp` (expiry) claims, from 1 to 176400 seconds, which is up to 49 hours. He sends this body to the Update Federation Issuer endpoint, `POST /v1/organizations/federation_issuers/{federation_issuer_id}`, with an `org:admin` OAuth access token:

```json
{"max_jwt_lifetime_seconds": 3600}
```

Assertions from the issuer must carry both `iat` and `exp`. One that is missing `iat` is rejected.